**Q: My MCP server returns sales numbers and I'd love to show a real chart right in the chat, maybe a form too. Is that possible, or only some experimental hack?**

It's possible with an official, Stable extension called **MCP Apps**. It allows MCP (Model Context Protocol) servers to display interactive UI elements, such as charts, forms and video players, inline within conversations in conversational MCP clients. Your chart and your form are both on that list.

The extension lives in the `modelcontextprotocol/ext-apps` repository on GitHub. Stable means that its protocol changes only with a new core protocol revision, so behavior is fixed within a revision. MCP Apps is an optional addition to MCP and not part of the core protocol. A quickstart is available at https://apps.extensions.modelcontextprotocol.io/api/documents/Quickstart.html.